People who wanted to enter text with Vim keys in Claude Code had two ways to turn that on: the /vim command or the /config command. Anthropic added the option to its terminal coding tool in release 0.2.34, where the changelog describes it as "Vim bindings for text input - enable with /vim or /config".